By default in Claude for Government, a hook or custom status line that a member configures in personal or project settings does not run in Claude Code, because **Member-added hooks** starts as **Blocked**. That block leaves two things running: hooks the administrator defined, and, in Claude Desktop, hooks packaged inside plugins. An administrator who wants a command to fire in everyone's sessions, such as one logging an audit record after each tool use, adds it under **Managed hooks**, which starts empty. Both settings appear once the agency has Claude Code early access.